When the model in a commerce-agents shopping or merchant agent (repository anthropics/commerce-agents) passes ids that lack provenance to a presentation tool, the component's enrich hook removes them and adds a note listing which ones it removed. A call can lose all of its ids this way. In that case it returns as a held call if a gate is named, or as an error if none is, and the mechanism is the hook raising `PresentationRefused`.